**I'm setting up an eval that compares the Opus 5 generation side by side. Which versions exist, what are their IDs, and will I need different length caps for each?**

The current Claude Opus 5-series has three models on the Claude API, and these are their aliases (the short model IDs):

- `claude-opus-5-6` for Claude Opus 5.6
- `claude-opus-5-5` for Claude Opus 5.5
- `claude-opus-5` for Claude Opus 5

One set of length caps fits all of them. Claude Opus 5.6, Claude Opus 5.5 and Claude Opus 5 are each Active, each has a context window of 1M tokens, and each allows up to 128K output tokens. Watch the last alias: Claude Opus 5 has no minor version number in its ID.